**I'd like to branch on specific failures when creating Workspace members. Where in the error response does the code live, and is the list of codes exhaustive?**

For the Claude API's beta Create Workspace Member endpoint, each endpoint-specific code is the value of `error.details.error_code` in the response body. Two such codes are defined:

- `workspace_member_limit_exceeded`, returned with HTTP status 400
- `sandbox_egress_restricted`, returned with HTTP status 403

Those two are not the only ways the call can fail. Like every method in the API, this one can also return the general HTTP errors. A sensible handler checks `error.details.error_code` for the two named values first and keeps a fallback branch for any other error response.